The Claude API has the longest model list for task budgets, the Messages API beta (header `task-budgets-2026-03-13`) that sets an advisory token allowance for an agentic loop. Grouped by family, the supported models are:

- Fable: Claude Fable 5.2, Claude Fable 5.1, Claude Fable 5
- Mythos: Claude Mythos 5.2, Claude Mythos 5.1, Claude Mythos 5, Claude Mythos Preview
- Opus: Claude Opus 5.6, Claude Opus 5.5, Claude Opus 5, Claude Opus 4.8, Claude Opus 4.7
- Sonnet: Claude Sonnet 5.6, Claude Sonnet 5.5
- Haiku: Claude Haiku 5.5